One tool declaration is enough if a desktop agent built on Claude Fable 5.2 or Claude Mythos 5.2 has to run on more than one platform. The older `computer_20251124` cannot fill that role, since these models refuse it outside Amazon Bedrock. What they take in every place that offers computer use, Claude Platform on AWS among them for Claude Fable 5.2, is the computer toolset, declared in `tools` with the type `computer_toolset_20260801`.